Approving one skill script in Claude Code, and nothing else, means spelling out the script's exact absolute path in the permission rule. That works because Claude invokes the script by its absolute path and the rule is compared against the entire command line. A wildcard ahead of the path widens the approval beyond what was meant, so it should be avoided. Rules of this kind are written as `Bash()` rules, for example:

```text
Bash(python3 /path/to/my-plugin/skills/render-chart/scripts/render.py *)
```